# Troubleshooting: unexpected results from the `workspace_ids[]` filter on telemetry destinations

These entries apply to `GET /v1/organizations/telemetry_destinations`, the beta Claude API endpoint that lists an organization's OpenTelemetry export destinations. Its optional `workspace_ids[]` query parameter accepts up to 100 workspace IDs of the form `wrkspc_...` and keeps only destinations that cover at least one of them.

**The list is empty, although the organization has a destination for all workspaces.**
Check the workspace ID. An ID that doesn't belong to one of the organization's workspaces matches nothing, and that holds even for a destination whose `workspaces.type` is `all`. A typo, or an ID copied from a different organization, produces this result.

**A destination appears that never names the workspace.**
Being named is only one of three ways to cover a workspace. A destination covers it when its `workspaces.type` is `all`, when the workspace is in its `include` list, or when the workspace is absent from its `exclude` list. In the first and third cases the ID isn't written anywhere on the destination.

**A returned destination isn't enabled.**
The filter looks at workspace coverage, not at state, and destinations in either state can match. Read each result's `state` field, such as `{"type": "enabled"}`, to tell them apart.

**With several IDs, a result covers only one of them.**
That is the intended behavior. The rule is "at least one of these workspaces", not "all of them". To learn what covers one specific workspace, send that ID alone.

**There are more than 100 workspaces to check.**
Split the IDs into groups of at most 100 and make a request for each group.